One system in a different language from everything else was frustrating a software architect, who had to justify a rewrite to colleagues. Optiver's reasoning for a similar move appears in Anthropic's case study on the trading firm. Almost all of Optiver's software is written in C++. The exception was one large options trading system written in C, an older language, which couldn't easily share code with the rest of the firm. Optiver decided to rewrite it in C++ for two reasons. Teams across the firm could build on each other's work instead of maintaining separate versions of the same code, and engineers joining Optiver would find one familiar language everywhere. Optiver's engineers carried out the migration with Claude Code.